**A truncated MCP server URL in Claude Code**

Seeing a URL such as `https://mcp.example.com/…` in `/mcp` or in `claude mcp get` output, with only the host visible, is how Claude Code presents an organization-provided MCP server. For such a server, `claude mcp get` prints the names of headers and withholds their values, although those values remain readable to whoever can read the machine's managed settings. This display applies to servers that an administrator lists under `managedMcpServers`, a managed setting that needs v2.1.259 or later.